**Oracle AI Data Platform Workbench Databricks Migrator: an overview**

Oracle AI Data Platform Workbench Databricks Migrator is a plugin that Oracle made and that appears in the Claude plugin marketplace on claude.com. Its purpose is to let a user drive the Oracle AI Data Platform (AIDP) Databricks Migration Toolkit in natural language. The direction of travel is from Databricks to AIDP, which the listing writes as "Databricks→AIDP migration".

Oracle's listing says the plugin both plans and executes automated migrations, and it names four kinds of material that they cover: notebooks, jobs, schedules and catalog DDL. DDL stands for data definition language, the statements that define the objects in a catalog.

The work is divided into two passes. Pass 1 is a dependency rewrite. Pass 2 proceeds cell by cell, executing, verifying and fixing on a live AIDP cluster with Claude. A cell is one of the individual units that make up a notebook, so the second pass works at a finer grain than the notebook as a whole.

Three names are easy to confuse. Oracle AI Data Platform, or AIDP, is the destination of the migration. The AIDP Databricks Migration Toolkit is the tool being driven. Oracle AI Data Platform Workbench Databricks Migrator is the plugin through which a user drives that toolkit in natural language.